**Q: The command Claude wrote isn't even that long, yet Claude Code says its variables and substitutions expand to too much text. How can a short command be too big?**

What counts is the text after expansion, not the text as typed. The full message is `This command's variables and substitutions expand to more text than the permission check reads, so it was not run`. Once the variables and substitutions are expanded, the result is longer than the amount that Claude Code's permission check reads, and in that case Claude Code doesn't run the command. To fix it, ask Claude to rewrite the command with fewer variables and substitutions, or with shorter ones.